**Q: I see the Managed Agents TypeScript reference loop tracks calls in plain in-memory maps. Those vanish on a crash, so how can it claim to be restartable?**

You mean structures like these:

```typescript
const seen = new Set<string>();
const states = new Map<string, string>();
```

They do vanish, but the information originates elsewhere. The reference custom tool loop derives each tool call's state from the Claude Managed Agents session's own events, and it reads the session history when it starts. That is what lets it reconnect after a dropped stream or pick up after a restart.

One consequence needs your attention: a tool that was mid-run when the process died gets executed again after the restart. Design each custom tool to tolerate being repeated.